**Printing and caching restrictions in the Anthropic Python SDK's code**

A `print` call is allowed in the anthropic-sdk-python repository only inside `tests/`, `examples/`, `scripts/` or `bin/`; anywhere else, Ruff rejects it under rule `T201`. Caching has a similar restriction: the `lru_cache` provided by `_utils` is the one to use, and `functools.lru_cache` is caught by `TID251`. Ruff's `select` list in this repository is short, so a `noqa` comment naming a rule outside it has no effect and should be left out.